Adding a memory to a store in Claude Managed Agents for Amazon Bedrock (beta) takes a POST request, and seeing which memories a store holds takes a GET request. Both go to one URL, formed by appending `memories` to the store's ID:

```
/anthropic/v1/memory_stores/{memory_store_id}/memories
```

The Amazon Bedrock Memory Stores API calls the POST form Create a Memory and the GET form List Memories.